**Form types the Jotform connector can build**

Jotform's connector for Claude covers a wide range of form types. Its marketplace listing names surveys, research questionnaires, application and intake forms, request forms, lead generation forms, assessments, evaluation forms, feedback forms, quizzes, registration forms, RSVP forms, appointment booking forms and order forms. The list ends with "and more," so these are examples of what it builds, and other kinds of forms are possible too.